Claude Duet, Cowork, Claude Tag and the new projects experience are the only sources of sessions on the Compliance API remote session endpoints for Claude Enterprise organizations. Claude Code is not on that list. Its cloud sessions, including Claude Code cloud scheduled tasks, run on cloud infrastructure instead of the user's machine, and they count as remote sessions solely when they belong to a project in the new projects experience.